Should a trivia night host bot filter Claude's old reasoning out of the chat history before each new round? Its developer, running Claude Haiku 4.5 with thinking enabled, is about to write code for that.

The code isn't needed. On all Haiku models through Claude Haiku 4.5, on Opus models before Claude Opus 4.5, and on Sonnet models before Claude Sonnet 4.6, the Claude API automatically strips previous thinking blocks from the conversation history when they are passed back. Thinking blocks are generated in each turn's output but aren't carried forward as input tokens for later turns, which preserves token capacity for conversation content. The bot can return each response as received. This default is per model: Claude Haiku 5.5, Claude Opus 4.5 and later, and Claude Sonnet 4.6 and later keep previous thinking blocks.